**Q: Two sessions will share our worker hosts. I figured Anthropic keeps them separated, like it does in the cloud. Right?**

Not in a self-hosted sandbox. In a Claude Managed Agents (beta) cloud environment, Anthropic gives every session its own fresh Linux container. When you self-host, you become the operator of the hosts running the worker (the program that executes the agent's bash and file tool calls), and isolating sessions from each other becomes your task.

Other security work shifts to you in the same way. You harden the sandbox image, and you control network egress, meaning what the sandbox can reach outbound. Storing and rotating the environment key is also yours, except on Claude Platform on AWS and Claude Models on Google Cloud (Anthropic managed), where workers use platform credentials.